Who changed the note about the greenhouse watering schedule? Petra, a developer working for a plant nursery, wants her dashboard to answer that, and she first needs to know what kinds of "who" her code has to handle.

The notes are memories in a memory store on Anthropic's beta API. There, the type that identifies who performed an operation is `BetaManagedAgentsActor`. It is a choice among four types:

```
BetaManagedAgentsActor = BetaManagedAgentsSessionActor or BetaManagedAgentsAPIActor or BetaManagedAgentsUserActor or BetaManagedAgentsServiceAccountActor
```

The one behind an operation is therefore not always a person. The recorded ID may refer to a session, an API key, a user or a service account. Petra writes four branches, one each for `BetaManagedAgentsSessionActor`, `BetaManagedAgentsAPIActor`, `BetaManagedAgentsUserActor` and `BetaManagedAgentsServiceAccountActor`, so that her dashboard can label every case correctly.